**Why Windows policy for Claude Code does not reach WSL by default**

Claude Code running inside WSL looks for managed settings (organization policy) only under `/etc/claude-code`, so policy deployed to the Windows registry or to `C:\Program Files\ClaudeCode` is not applied there by default. An administrator who wants WSL on that machine to follow the Windows policy adds one value to an admin-only Windows location, either the HKLM registry or `C:\Program Files\ClaudeCode\managed-settings.json`. The value to add is `wslInheritsWindowsSettings` set to true:

```json
{ "wslInheritsWindowsSettings": true }
```